**`content` versus `incomplete_content`**

`content` and `incomplete_content` divide the output of a paused response in Resumable Messages, the Claude API beta for continuing a long turn in a later request. `content` lists the blocks that Claude finished, and the client returns them in an `assistant` message when it resumes. `incomplete_content` lists what was still in progress, for example an `incomplete_text` item with partial text. Those items exist for information only: never put them in `messages`, since the API replays incomplete blocks on its own.